**Q: Okay, maybe I'm imagining it, but scrolling in Claude Code's fullscreen mode in Ghostty feels slower than before. It used to speed up as I kept scrolling. Did something change, and can I have it back?**

You aren't imagining it. Claude Code 2.1.352 (December 17, 2026) turned fullscreen scroll acceleration off by default in three terminals: Terminal.app, Ghostty and Rex.

Only the default changed, and the feature is still there. To turn acceleration back on, set `wheelScrollAccelerationEnabled` to `true`. That one setting restores it whichever of the three terminals you use, and it concerns scrolling in fullscreen.